**Correct the thread or amend the file?**

If Claude's incident diagnosis misses once, a correction in the thread handles it. If the miss repeats, the playbook file behind the diagnosis is what needs amending. Both cases follow from a principle borrowed from the migration kit (the GitHub repository anthropics/code-migration-kit-with-claude-code): repair the playbook that generated a wrong diagnosis and not merely the answer it gave. That principle is the overarching rule of Anthropic's On-Call Kit, anthropics/oncall-kit.